The `"enabled"` thinking type is for older Claude models, the ones that came before adaptive thinking. It turns on extended thinking and is paired with `budget_tokens`, the thinking budget. Two limits apply to the budget: the minimum is 1024, and it must be less than `max_tokens`. These Ruby SDK arguments satisfy both:

```ruby
max_tokens: 16000,
thinking: { type: "enabled", budget_tokens: 8000 }
```